**Q: I was just made a tenant admin on Claude for Government. Where can I see how much credit we have left?**

Open the **Billing** page in Claude for Government's tenant admin area. It is built for tenant administrators and lists each billing account, meaning each funding pool of credit that Anthropic set up for your tenant. For every account you see two things: the **available balance**, and any credit that expired unspent since credit was last added to that account.

The same page is where you set spend caps per organization. A spend cap limits how much any one organization can draw from its billing account, so you can monitor balances and control spending in one place. The Billing tab shows up in the navigation only when credits apply to your tenant.